An events company runs a midday script that changes how Claude treats outside guests in its venue-planning Slack channels. The calls return successfully, but planners soon find that their work with Claude was cut off.

This is a side effect of changing `guest_policy` in the Claude Tag API, a beta for Claude Enterprise organizations only. The policy decides what Claude does while a Slack guest is in a channel.

Changed on a channel, it can end that channel's running sessions, including when Set Up Slack Channel makes the change. The sessions end in the background, and the response comes back without waiting.

Changed on a workspace, it ends nothing immediately. A session in a channel inheriting the policy can still end upon its next message. Either route can interrupt planners, so the company moves the script to a time when they aren't mid-session.